**I ran `/code-review` in Claude Code and all I see is a card of findings, even in Verbose view. If I can't see what's under it, people I share the session with can't either, correct?**

Don't count on that. Recipients of a shared Claude Code cloud session or Remote Control session can read tool inputs and results, and that includes the ones sitting behind connector widgets and artifact cards. The **Verbose** view expands tool calls so that you can check them before sharing, but some items still appear only as a card there, and the `/code-review` findings list is one example. Treat the tool input and the result behind such a card as readable by anyone who opens the link. If either could contain something recipients shouldn't see, keep the session **Private**.